The `/ip-legal:invention-intake` skill, in the ip-legal plugin of Anthropic's claude-for-legal repository, gives urgent cases urgent flagging. Two findings trigger it: a US public disclosure within the past year, or any public disclosure with foreign rights in scope. Claude is told to say so at the top of the invention screen memo, right after the bottom line, in this form: "Time-sensitive — US bar runs [date], foreign rights already at risk." The placement lets a lawyer see the finding immediately.